A finance manager at a logistics company must forecast next month's AI spending. Engineering plans to move from Claude Opus 4.7 to Claude Opus 4.8 and expects to send about 10 million tokens and receive about 2 million. Tokens are the units in which text is counted and billed.

Claude Opus 4.8 costs $5 per million input tokens and $25 per million output tokens. Input is the text sent to the model, and output is the text it writes back. At those rates, 10 million input tokens come to $50 and 2 million output tokens come to another $50, for $100 in total.

Anthropic left these prices unchanged from Opus 4.7, so he can keep the same per-token rates in his spreadsheet after the switch.